**Miro connector: diagram and doc tools**

The Miro connector for Claude names two diagram tools and three doc tools on its claude.com marketplace listing:

```
diagram_create
diagram_get_dsl
doc_create
doc_get
doc_update
```

Diagrams and docs are both among the kinds of content that the connector lets Claude place on Miro boards, alongside frames, sticky notes, images and tables.